**Q: My Claude Code mod holds a command until someone approves it. People sometimes walk away for a while, so will the hook time out?**

That depends on how the hook waits. Time spent inside `$.ui.ask`, the mods API method that asks the user a question, doesn't count against the hook's time limit. Time spent awaiting a promise of your own does count, so keep the wait inside `$.ui.ask`.

A timeout matters here because Claude Code skips a hook that times out, and the command your `tool.call` hook was holding would then run. To refuse it instead, chain a `.catch` handler onto the registration that `on` returns. That handler is separate from the `catch` block you put around `$.ui.ask` inside the hook.